To give a board more than year-over-year growth to look at, a food bank compared itself with local peers and with food banks of similar size nationwide, without hiring the outside consultants such work would otherwise have needed. The raw material was Form 990 filings, the public financial statements of nonprofits. Claude set government funding against donor funding and compared pounds distributed, meals and fundraising efficiency. The comparison was later repeated for individual events to decide where staff time returns the most. A Claude customer case study attributes this work to Scott Burns, President and CEO of Montgomery County Food Bank.